An administrator who wants to decide which folders Claude may work in under Claude Desktop on 3P (third-party) writes a list of folder objects into the managed configuration. No list at all means every folder is open, and a list with zero entries means no folder is. Each folder on the list is readable and writable by Claude except where its `mode` is set to `ro`, which makes it read-only. Shell commands in Code sessions are restricted by the list only in part. The key that holds this list, supported from version 1.2581.0 onward, is `allowedWorkspaceFolders` ("Allowed workspace folders").